**Limiting a Claude Code hook to certain tools**

To make a hook react to one tool, several tools or every tool, Claude Code uses a short string. Naming a single tool, as in `"Write"`, selects just that one. Joining names with a pipe covers both, and `"*"` or an empty string covers everything:

```json
"matcher": "Write|Edit"
```

Capitalization counts: a lowercase `"bash"` will miss the Bash tool. Only three hook events filter tools in this way, namely PreToolUse, PostToolUse and PermissionRequest. The string is known as the hook's matcher.